# The three parties in MCP authorization discovery

The Model Context Protocol (MCP) specification, version 2026-07-28, illustrates authorization discovery with an example flow among three participants. The **MCP client** wants to make requests. The **MCP server** answers them and plays the OAuth role of resource server. A separate **authorization server** issues access tokens.

At the start, the client holds no token. It sends an MCP request anyway, and the MCP server responds with HTTP `401 Unauthorized`. A `WWW-Authenticate` header may accompany that response, but a client cannot count on it being there.

The whole flow has five stages in a fixed order:

1. The unauthenticated request and the 401 response.
2. Retrieval of protected resource metadata from the MCP server. This document, defined by RFC 9728, names the authorization server.
3. Retrieval of authorization server metadata from the authorization server, which tells the client about that server's endpoints and supported capabilities.
4. The OAuth 2.1 authorization flow and the token request.
5. MCP requests that carry the access token.

Stage four involves only the client and the authorization server, and it begins after the client has the authorization server metadata in hand. The token request is addressed to the authorization server, which returns the access token. The MCP server is not the recipient of that request.

In stage five the client goes back to the MCP server, sends its MCP request with the token, and gets an MCP response. Further MCP communication proceeds with the valid token.